**Who can read Claude Academy enrollment data through the API**

Three conditions decide whether an organization can pull its members' Claude Academy course progress from the Claude API. The organization has to be a Claude Enterprise organization, since Claude Platform (Claude Console) organizations are excluded. HIPAA readiness must not be enabled on it. Finally, the request has to carry an Admin API key whose scopes include `read:academy`. These are the access rules for List Academy Enrollments, the endpoint at `GET /v1/organizations/academy/enrollments`.